Once a team runs two kinds of Claude Managed Agents in NVIDIA OpenShell sandboxes, three questions appear that a single common `policy.yaml` cannot answer. Who sets the reach of each kind? What keeps all sandboxes, hand-edited ones among them, within that reach? How does an operator learn a new agent's needs without opening all access and reading logs afterwards? These questions are the motivation given in the README of `openshell-policy`, a quickstart in Anthropic's claude-quickstarts repository.